**Zero-token request, JSON schema output, extended thinking on. Rejected. Which of the two is to blame?**

Each would cause the failure by itself. The Claude API returns `invalid_request_error` for a `max_tokens: 0` request, the kind used to pre-warm the prompt cache, if it enables extended thinking (`thinking.type: "enabled"`) or asks for structured outputs through `output_config.format`. Both features imply generated output, which a zero-token budget cannot produce.

Be careful about simply deleting the thinking setting to get past the error. The thinking configuration and `output_config.effort` are rendered into the prompt, so a pre-warm whose values differ from those of your real requests can write a cache entry that real traffic never hits.